**Q: What exactly does the effort-changing message look like in JSON? Do I write an instruction in it, like "use low effort now"?**

No instruction text is needed. On the Claude Messages API, per-message effort (beta, select models) uses an effort-only system message: the role is `system`, `content` is empty, and the new level goes in the message's own `output_config.effort`.

```json
{"role": "system", "content": [], "output_config": {"effort": "low"}}
```

Add that object to the `messages` array, alongside the `user` and `assistant` turns. The request's top-level `output_config.effort` should keep whatever value it had before. If the conversation began at `high`, the top-level field still says `high`, and the system message carries the change. The request also needs the beta header `mid-conversation-output-config-2026-07-01`.